# Where PHI travels in Claude Desktop on 3P with Amazon Bedrock or Google Cloud's Agent Platform

Claude Desktop on third-party (3P) is a deployment mode of the Claude Desktop app in which model inference runs through a provider that the organization configures. Under HIPAA, the first question about such a deployment is who receives protected health information (PHI) that a user uploads.

With Amazon Bedrock or Google Cloud's Agent Platform as the provider, the app does not send user data, prompts, or completions to Anthropic. Anthropic therefore does not interact with PHI that a user brings into the app. That content is transmitted to only two kinds of recipient:

- the organization's cloud service provider
- any remote MCP (Model Context Protocol) servers that the organization chooses to configure

The requirements for a HIPAA-compliant solution match those two recipients. The organization needs a business associate agreement (BAA) in place with its cloud service provider. It should also review each MCP server for HIPAA compliance, and the review should happen before the server is connected to Claude Desktop on 3P.

One exception exists, and it belongs to Google Cloud's Agent Platform. An organization there can turn on data sharing for a Claude model. Once it does, Anthropic has access to the prompts that users send to that model and to the responses that the model returns. For such a model, the statement that Anthropic does not interact with uploaded PHI cannot be relied on, because Anthropic has become a further party with access to the prompts and responses.